**Adapting the zoom tool to a standard-tier Claude model**

Running the Claude Cookbook zoom tool against a model on the standard resolution tier takes a two-line change, since that tier allows only 1568 pixels per side and 1568 visual tokens (28×28-pixel patches) per image. The defaults of 2576 and 4784 suit high-resolution-tier models like claude-fable-5. Both limits live in constants at the top of the tool's Python code, `MAX_EDGE` and `MAX_TOKENS`, and each should become 1568:

```python
MAX_EDGE = 1568
MAX_TOKENS = 1568
```